Can a provisioning script change the default spend limit for a whole group in Claude Enterprise? It cannot do so through the Spend Limits API. Group defaults, along with seat-tier and organization-level ones, are set in claude.ai settings, and the API is unable to delete those rows through `DELETE /v1/organizations/spend_limits/{spend_limit_id}`. What the script can do is set or clear an override for an individual member. For setting one, `POST /v1/organizations/spend_limits` accepts only a scope whose `scope.type` is `"user"`.